Running parallel-cli commands and handing back whatever they output is assigned to a subagent in the Parallel plugin for Claude, and reading files is outside its abilities. The marketplace listing calls it `parallel-subagent` and describes it in two sentences: "Runs parallel-cli commands and returns output. Cannot read files."